An unreviewed reply is output from Claude that an app passes straight to a user, with no person reading it in between. On Claude Platform, developers who build this kind of app have to accept that whatever Claude writes is exactly what the user gets. The prompt therefore has to cover three points: where the reply goes, how it should look, and what to leave out. A dentist's booking app that texts each patient Claude's reminder the day before a visit is one such app.